**Joining via invite link: steps for Claude members**

An invite link adds a person to a Claude Team or Enterprise organization in these steps:

1. Click the link the admin shared.
2. Sign up or log in if prompted.
3. The email domain is checked against the organization's allowed domains; a mismatch shows an error.
4. Once verified, the person is normally added automatically at the lowest available seat tier.

Existing members are redirected to the chat interface. Admin approval can still be needed at the seat limit or, on some plans, for university email addresses.